A concert promoter's developer signed in to the company's ticketing account once, by hand, and baked that browser profile into the image his agent uses. The agent only needs public venue pages, but that account can also issue refunds.

With the browser toolset, in beta in the Claude Python and TypeScript SDKs, the browser starts from a fresh profile and credentials stay out of its environment. The profile must not be signed in to any account whose data or actions he wouldn't hand to Claude.

The `javascript_exec` member, which runs script in the page and is off by default, makes the risk concrete. It runs with the page's own authority: its cookies, its storage and its signed-in sessions. He rebuilds the image with a clean profile and removes any secrets from the container's environment variables.